**Q: I came across `managed-agents/chat-sdk` in Anthropic's claude-quickstarts repo on GitHub. What does it build, and how do the parts fit together?**

It builds a research analyst that you talk to in a browser chat, with a sidebar listing your sessions. The project is the Chat SDK × Claude Managed Agents quickstart in anthropics/claude-quickstarts, and it runs as a long-running Node server built on Hono.

A message takes a short path. The page's `useChat` posts it to `/api/chat`. The web adapter of Vercel's Chat SDK, a chat layer that serves many platforms through one handler, receives it in `onDirectMessage`. From there it goes to Claude Managed Agents, Anthropic's server-side agent service, where one persistent session per conversation does the research.